To see a weekly plan on a phone or laptop after building it in a chat with Claude, a user can go to goonyai.com. That site shows everything planned with Goony, a weekly planner plugin for Claude. The plugin's marketplace listing puts it this way: "Everything also shows up on goonyai.com, on your phone or laptop."